**"Read only" workspace folders in Claude Desktop: what the mark covers**

"Read only" is a mark that an Enterprise plan owner can put on an allowed workspace folder in Organization settings > Capabilities, one of the beta Claude Desktop controls that need version 4.29.0 or later. It stops Claude's file tools from changing files in that folder, and it covers those file tools only. In the Code tab of Claude Desktop, commands, MCP servers and hooks can still change a "Read only" folder, and they can still reach other folders.